A podcast-transcript summarizer has long carried a workaround: its servers define both `ANTHROPIC_API_KEY` and `ANTHROPIC_AUTH_TOKEN`, and the code strips `X-Api-Key` so that only the authentication token is sent. While moving to Claude API version `2026-10-21`, the developer is about to rename the stripped header to `Authorization`.

That edit would remove the token. Keys and tokens now share `Authorization`, so in the Python, TypeScript, Go, PHP and Ruby SDKs this stripping code should be deleted outright.

Deleting it leaves one thing to check. A client now holds one credential, and it has to be the token. When none is passed in code and both environment variables are set, the client uses the key. The summarizer is written in Python, so it passes the token explicitly, which stops any lookup in the environment:

```python
client = Anthropic(auth_token=token)
```